Amara manages a development team at a retail chain. Her engineers lose hours working around old code, yet the finance committee will not approve a cleanup without a number attached and a plan that starts small. She needs an argument for spending the money and a sequence for rolling out the work.

Two of the topics in the on-demand Anthropic and Deloitte webinar "Transform Legacy Systems into Strategic Assets: Code Modernization with AI" line up with those needs. "The Business Case for Modernization" deals with quantifying the cost of technical debt on developer productivity, technical debt being the accumulated burden of old code that slows later work. "Implementation Guidance" deals with building a phased approach that goes from a pilot to enterprise-wide transformation. For Amara, the first topic bears on the figure the committee wants, and the second bears on beginning with a limited trial before widening the effort.